A core facility manager, Devon, is planning a lunchtime study group and needs a syllabus. He would like one theme per meeting and has started inventing topics on a whiteboard.

He can borrow the outline of AI Fluency for Scientists (beta), a Claude Academy course that is divided into six sections. In order, they are:

1. Lay the groundwork
2. Give AI the context and goals it needs
3. Build good habits for working with AI
4. Learn to work agentically
5. Find the edge of Claude's evolving capabilities
6. Set benchmarks for the progress that matters to you

Six meetings would cover one section each. The group would begin with planning and data-sharing rules and finish with members creating their own benchmark, a standard test for judging new models.